Claude Fable 5.2 has a counterpart called Claude Mythos 5.2, and the two are one model. Their specifications match, with a 1M-token context window and 128K max output, and so do their prices of $8 per million input tokens and $40 per million output tokens. The difference is who may use the Mythos version: Anthropic offers Claude Mythos 5.2 only to organizations verified through one of its verification programs, so an unverified organization has no access to it.